**When a price counter comes up on a quote we already built, I'd expect the skill to work from what it saved instead of going back into the CAD model. Is that correct?**

That is correct. In the quote-build skill of the Claude for Manufacturing plugin, a price counter re-derives from the operation record, and it never reopens CAD. The operation record is kept with the quote. For each operation it includes setup and run as low, expected and high values with units, the quantity breaks they were priced at, every source cited, and the geometry estimate's `document_ref` and approval state. Revisions to the quote re-derive from that same record.